**Q: Does `"thinking": null` on a fallback entry turn thinking off?**

No. With the `server-side-fallback-2026-07-01` beta header on the Claude Messages API, `null` makes the attempt use the thinking `type` that the fallback model uses when a request leaves out `thinking`.

```json
{"fallbacks": [{"model": "<substitute model>", "thinking": null}]}
```

The same happens when the entry omits `thinking` and either the request sets none or the fallback model doesn't support the request's thinking type. One exception: an unsupported `between_tools` becomes `disabled` where the model supports that. The request's `thinking.display`, which controls how thinking content appears in the response, still applies where the fallback model allows it.